# Worked Example: A Claude Cookbooks Notebook That Stops with an Error

Suppose a developer runs a notebook from Claude Cookbooks, Anthropic's GitHub repository of code and guides for building with Claude, and one cell fails. The repository's issue guidelines shape what she does next.

**Choosing the channel.** The guidelines sort usage questions three ways. Questions about the API or SDK go to the Claude Documentation at docs.claude.com first. General help belongs in the Discord community at anthropic.com/discord. An issue with a specific cookbook is opened as an issue referencing the notebook. Her failure is in one particular notebook, so she takes the third route.

**Filling in the report.** She covers the four items that the guidelines say good bug reports include:

| Item | What she writes |
|---|---|
| File or notebook affected | The name of the notebook |
| Steps to reproduce | The cells she ran, in order |
| Expected vs actual behavior | The output she expected and the error she got |
| Environment | Her Python version and OS |

**Keeping to the code of conduct.** All contributors are expected to be respectful and constructive, so she describes the failure and stays on topic. Issues that are spam, off-topic or in violation of community standards may be closed without response.

**Following the issue.** Four stages come after submission. In Triage, the maintainers label and categorize her issue. In Discussion, they may ask her clarifying questions. Decision concerns proposals, where the maintainers say whether the idea fits their roadmap. In Action, an accepted item is scheduled for work or pull request review.